A lead developer at a small logistics software company has been asked to use a language model to look for security holes in the company's codebase. She wants written guidance and something she can run this week.

Anthropic published a guide for this job on May 27, 2026, titled "Using LLMs to secure source code". It shares best practices for working with Claude Opus to build a threat model (a decision about what counts as a vulnerability), discover vulnerabilities in a codebase, and then verify, triage and patch them. The advice comes from Anthropic's work with security teams on their own code and on open source software, and Anthropic says it doesn't have all the answers.

For the hands-on part, an accompanying repo includes skills for interactive workflows and a demo harness for autonomous scanning. The guide names the skill that implements each step as the reader reaches it.